**List Skill Versions on Microsoft Foundry**

List Skill Versions, a beta endpoint of the Claude API, is reached on Microsoft Foundry through the resource's own host, `$ANTHROPIC_FOUNDRY_RESOURCE.services.ai.azure.com`. The path begins with an `/anthropic` prefix ahead of `/v1/skills/$SKILL_ID/versions`, and the Foundry key is sent in an `api-key` header.

```bash
curl https://$ANTHROPIC_FOUNDRY_RESOURCE.services.ai.azure.com/anthropic/v1/skills/$SKILL_ID/versions \
    -H 'anthropic-version: 2026-10-21' \
    -H "api-key: $ANTHROPIC_FOUNDRY_API_KEY"
```